**Three deception claims compared in the claim-chart element templates**

The claim-chart skill in Anthropic's litigation-legal plugin (GitHub repository anthropics/claude-for-legal) includes a reference file, `element-templates.md`, of baseline elements for common civil claims. The lists are a starting point; the jurisdiction's pattern jury instruction or governing statute controls. Three templates concern misleading statements or silence.

| | Negligent misrepresentation | Fraudulent concealment | §10(b) / Rule 10b-5 securities fraud |
|---|---|---|---|
| Number of elements | Five | Five | Six |
| Conduct | Misrepresentation of material fact | Concealment or suppression of a material fact, plus a duty on the defendant to disclose | Material misrepresentation or omission (omission actionable when there is a duty to disclose) |
| State of mind | No reasonable grounds for believing it true; intent to induce reliance (or made in the course of business for guidance of others) | Intent to defraud (concealing with purpose of inducing reliance) | Scienter: intent to deceive, manipulate or defraud, or at minimum recklessness |
| Plaintiff's position | Justifiable reliance | Unaware, and would not have acted as it did with knowledge | Reliance, presumed under fraud-on-the-market per *Basic Inc. v. Levinson*, 485 U.S. 224 (1988) |
| Harm | Damages proximately caused | Damages | Economic loss and loss causation |
| Other | None | None | Connection with the purchase or sale of a security |

Negligent misrepresentation draws on Restatement (Second) of Torts § 552. Some jurisdictions require a fiduciary or special relationship and others do not, and the economic loss rule may bar recovery for purely economic loss.

The securities template rests on *Dura Pharmaceuticals, Inc. v. Broudo*, 544 U.S. 336 (2005) and *Stoneridge Inv. Partners v. Scientific-Atlanta*, 552 U.S. 148 (2008). It warns that PSLRA heightened pleading standards apply in federal court, where scienter must be pleaded with particularity giving rise to a strong inference. Class certification needs additional *Halliburton* / *Amgen* analysis.